**Comparison: The Three Production Paths in a social-content-engine Calendar**

In the Okonkwo Mechanical worked example for social-content-engine, a skill in Anthropic's small-business plugin, the content calendar's columns are Date, Channel, Path, Theme, Asset type and Angle. Theme is one of Useful, Offer, Proof or People. Path says how a row gets made, and it takes three forms.

| | Canva (social) | Repurpose | Text-only |
|---|---|---|---|
| July rows | Six | One | One |
| Sample row | Jul 15 Instagram feed, Proof, square post | Jul 8 Facebook, Useful, 1200×630 | Jul 11 email, Offer, email body |
| Design work | Three candidates per row | Reuses the Jul 8 Instagram design and costs no generation | No Canva design |

Before moving on, Claude restates this six, one and one split and asks the owner, "Good to lock this?"

Canva rows carry the most steps. Claude fires three candidates (design options) in parallel, exports all of them to permanent PNGs, and looks at each. A defective one, such as a design whose headline is still template-default lorem text, is regenerated singly while the rest of the row stands. The owner picks from three good options in one carousel.

The wording draws on the business's voice profile in `shared/voice-profile.md`, which for this owner means short sentences, contractions and "the work" instead of "solutions." Claude returns to the profile before each caption and avoids phrases on the owner's never-do list, such as "reach out."

Delivery differs as well. The business has HubSpot Starter, which lacks social staging, so the social posts go out by the CSV path: a file for import into Buffer or Later. The owner pastes the email into his email tool himself.